"I've sat through enough talks that are all theory," a freelance software architect tells a colleague. She is advising a retailer on building AI agents and wants to see what a real engineering organization built and why it chose that design. Anthropic's webinar "Scaling AI Agent Development at Netflix" is described as that kind of session. In Anthropic's words, it "goes beyond theory to show real implementations, architectural decisions, and demonstrated productivity improvements powered by Claude Sonnet 4.5." Those three items match what she is after: working systems at Netflix, the design choices behind them, and productivity gains that Anthropic describes as demonstrated and attributes to the Claude Sonnet 4.5 model. The webinar is available on demand on claude.com, with speakers from both Netflix and Anthropic.